The cash-flow-snapshot skill in Anthropic's Small Business plugin outputs an XLSX workbook in addition to its chat summary, as the skill's worked example shows. The workbook's file name carries a date; the sample is `cash-flow-snapshot-2026-04-23.xlsx`. It contains three sheets, named Summary, Detail and Risks.